The Console session URL shows a Claude Managed Agents session, a single run of an agent, live:

```
https://platform.claude.com/workspaces/default/agents/sessions/{session.id}
```

Two parts vary. `{session.id}` is the ID of the session that `sessions.create()` made, and `default` is swapped for the slug of the user's workspace. Runtime code prints this link right after creating the session so that the user can open it and follow along.